**Mixing GET and DELETE in one MCP tool**

Suppose an MCP connector for Claude exposes one tool that can send GET to fetch a record and DELETE to remove it. Submitted to Anthropic's directory, that tool is rejected, because it combines a safe HTTP method with an unsafe one. GET, HEAD, and OPTIONS are examples of safe methods, while POST, PUT, PATCH, and DELETE are examples of unsafe ones. The typical offender is a general-purpose tool named something like `api_request`, where a `method` parameter selects the operation, and connector authors shouldn't ship it.